A cleanup job that logs each host rule it removes from a Claude Tag Bundle can take the ID from the response. The beta Claude Tag API, for Claude Enterprise organizations only, confirms a domain entry deletion with `{"type": "bundle_domain_deleted", "bundle_domain_id": "apr_01Tk7mWb4XcQ9dF2yLs8Vn3e"}`. Claude may have wider access after an allow or block entry goes away, because the environment might allow what the entry stopped. The Python SDK exposes the ID on the object that `delete` returns:

```python
client = anthropic.Anthropic()

entry_id = "apr_01Tk7mWb4XcQ9dF2yLs8Vn3e"
bundle_id = "capp_011CZkZjLP1cWxj5EtMmdgbq"

deleted = client.beta.organization.claude_tag.bundles.domains.delete(
    entry_id, bundle_id=bundle_id
)
print(deleted.bundle_domain_id)
```